Which dynamic workflow run finished, and how did it end? In a Claude Managed Agents session (beta), one streamed event answers both questions. Read `event.workflow_run_id` for the run's ID and `event.result.type` for the manner of its ending, on the event whose type is `workflow_run.status_ended`. This TypeScript case, from a `switch (event.type)` inside the stream loop, logs the pair:

```typescript
case "workflow_run.status_ended":
  console.log(`Run ${event.workflow_run_id} ended: ${event.result.type}`);
  break;
```